# Questions and answers on Zoom Contact Center API paths

These answers follow the Contact Center endpoint inventory in the Zoom plugin for Claude, with operation IDs in parentheses.

**How is an SMS sent?**
A POST to `/contact_center/sms` sends it (`contactCenterSMS`). The SMS tag contains no other operation.

**Where are skill categories managed?**
They sit beneath the skills path. `/contact_center/skills/categories` takes GET to list them (`listSkillCategory`) and POST to create one (`SkillCategoryCreate`). `/contact_center/skills/categories/{skillCategoryId}` takes GET (`getSkillCategory`), PATCH (`SkillCategoryUpdate`) and DELETE (`SkillCategoryDelete`) to read, update and delete a category.

**Do variable groups have a similar layout?**
Yes. Variables are listed with GET and created with POST at `/contact_center/variables` (`variables`, `createVariable`), and one is read, updated or deleted at `/contact_center/variables/{variableId}`. Groups follow that pattern at `/contact_center/variables/groups` and `/contact_center/variables/groups/{variableGroupId}`.

**How does a caller find the teams related to a given team?**
Two GET calls cover the two directions: `/contact_center/teams/{teamId}/parents` lists parent teams (`getTeamParentTeams`), and `/contact_center/teams/{teamId}/children` lists child teams (`getTeamChildTeams`).

**Is moving a team a separate operation?**
It is. PATCH `/contact_center/teams/{teamId}/move` moves a team (`moveTeam`).

**Which call changes a user's status?**
That depends on how many users are involved. PATCH `/contact_center/users/{userId}/status` updates the status of one user. PATCH `/contact_center/users/status`, with no user ID in the path, batch updates the statuses of several users (`Batchupdateuserstatus`).

**What base URL precedes these paths?**
All of them are relative to `https://api.zoom.us/v2`.